**S3 data access through the self-hosted Agent Proxy's AWS identity**

An `identity: aws_credentials` entry in the secrets file of Claude Code's self-hosted Agent Proxy makes the proxy sign requests to the entry's `allowed_hosts` as its own AWS identity. When sessions need Amazon S3 data through that entry, take three steps. List each bucket's own S3 host in the entry. Grant the identity S3 access per bucket and prefix. Keep S3 Block Public Access turned on. The hosts in this entry must be exact hosts.